One upstream MCP server starts working after a configuration edit, and another one on `192.168.0.0/16` stops being allowed. In an MCP tunnel on Claude Platform, currently a research preview, this pattern follows from how the proxy handles a custom allowlist: the RFC1918 private ranges it accepts by default are dropped as soon as you supply your own list. The remedy is to name every private range your servers use, here `192.168.0.0/16`, next to the new CIDR in `upstream.allowed_ips`.